**Q: I pasted a couple of extra request headers from a chat message into my Claude Code config, and now requests fail with an error pointing at one pair by its position. What's going on?**

The pasted text probably contains a character that an HTTP header can't carry, such as a curly quote or a zero-width space. In Claude Code v2.1.227 or later, such a character in a name or value of `ANTHROPIC_CUSTOM_HEADERS` makes the request fail, and the error identifies the offending pair by position. Retype that pair by hand.

The variable adds custom headers to requests in `Name: Value` format, with a newline between multiple headers:

```json
{
  "env": {
    "ANTHROPIC_CUSTOM_HEADERS": "X-Team: platform\nX-Project: billing"
  }
}
```